**Recommendations (Claude Enterprise smart reports)**

Recommendations gathers a smart report's suggestions into one list. That list includes recurring workflows to turn into skills, examples of complex work from across the team, and rules to add to your code repository. To send a finding to the people who can act on it, share it as an artifact. Smart reports are the Claude Enterprise feature that analyzes how a team uses Claude.